**Q: I'm new to all this, and "multiagent" and "memory stores" keep coming up in the "Ship Your First Managed Agent" workshop. What do those words mean in Claude Managed Agents?**

Anthropic's workshop describes multiagent as a coordinator with a roster of agents, each running as a thread. In its scenario, the coordinator is an incident commander that opens one investigator thread for each on-call alert.

Memory stores are persistent folders mounted into the session, either read-only or read-write. The workshop uses one of each kind: team history is read-only and seeded from `memory-seed/`, and the agent's notebook is read-write and empty to start. Memory attaches when a session is created, so a new session is needed after adding it.